After copying a request from a colleague's project into her unattended backend script, a sales operations specialist is told by Zoom that the person she is looking up doesn't exist. The colleague's version runs fine.

The likely cause is the `me` keyword, whose use in the Zoom REST API depends on the OAuth app type. User OAuth apps, which act per user with consent, use it in paths of this form:

```
users/me/...
```

Server-to-Server OAuth apps, built for backend automation, should not use `me` and should supply a real userId or email where required.

According to the Token + Scope Playbook in the partner-built Zoom plugin (Anthropic's knowledge-work-plugins repository), breaking this rule is often the reason for `1001 user does not exist` or "invalid access token" on `users/{id}` calls. If her script uses Server-to-Server OAuth, she replaces `me` with a real userId or email.